In a 3D printing shop's quoting agent, Claude works with slow slicing jobs through async tools: its requests carry `status` on `tool_result` blocks and include the `wait_20261101` tool. They also set the beta `server_timeout_minutes` parameter. The developer tries to requote the whole back catalog as a background job, and validation errors come back.

All three items are unsupported in the Message Batches API, which processes Messages requests asynchronously. Async tools aren't available in batch requests, so either `status` on a `tool_result` block or the `wait_20261101` tool returns a validation error. The `server_timeout_minutes` parameter (Server timeout, beta) returns one as well, because a batch request uses the default server timeout.

The batch version of each request has to omit all three. Tool use in general can still be batched, including all server tools.